**Decision guide: should `agents.update` include `version` in Claude Managed Agents?**

Every agent in Claude Managed Agents (beta header `managed-agents-2026-04-01`) has a version number. On `agents.update`, the current `version` is an optional concurrency key, meaning a value that the server checks before applying your change. The choice depends on how many writers the agent has.

| Situation | Send `version`? | Result |
|---|---|---|
| One flow owns the agent, such as a CI job syncing checked-in definitions | No | The update applies unconditionally and the server increments the version |
| Concurrent writers are possible | Yes | A mismatch returns a 409, so you always update from a known state |

Omitting the key removes a round trip, because a provisioning script doesn't have to read the agent in order to write it back. In the Python SDK:

```python
BETAS = ["managed-agents-2026-04-01"]
updated = client.beta.agents.update(
    researcher_id,
    system=NEW_SYSTEM_PROMPT,
    betas=BETAS,
)
print(updated.version)
```

A second question follows either choice: is this agent listed in a coordinator's `multiagent` roster? A coordinator is an agent that delegates to the child agents in that roster, and the roster pins each child's version at the moment the coordinator is created. A successful update to the child therefore changes nothing for existing coordinators, which continue to use the older version. To pick up the new one, update the coordinator as well. Any field works, including `multiagent` itself:

```python
client.beta.agents.update(
    coordinator_id,
    multiagent={"type": "coordinator", "agents": [researcher_id, writer_id]},
    betas=BETAS,
)
```

That update re-resolves the roster against the latest version of each child.